A community theater's production manager is planning the spring season. She wants to sketch ideas loosely, then turn them into a budget table, and then pass the figures along, and she would like to stop jumping between separate apps to do it.

Anthropic introduced three features that cover those steps inside Claude: Claude Whiteboards, Claude Sheets, and Claude Data. With them, users can brainstorm on whiteboards, build sheets, and share data directly in Claude.

For her season planning, the three activities match what she already does. She can brainstorm show ideas on a whiteboard, build the budget as a sheet, and share the data, all directly in Claude. The announcement carrying these features is titled "Introducing Claude Whiteboards, Claude Sheets, and Claude Data."